Who holds the environment key after workers leave the hosted Managed Agents service for a self-hosted Claude Managed Agents server? The process that polls for work does, and session containers don't: they use the work item's secret. That split is part of a three-step move. The poller receives the base URL, environment ID, and key from the `export` lines of the admin CLI (`ANTHROPIC_BASE_URL`, `ANTHROPIC_ENVIRONMENT_ID`, `ANTHROPIC_ENVIRONMENT_KEY`). It starts with the shell settings `INPUTRC`, `HISTFILE`, and `histchars`. Finally, you make the production worker changes and verify every session's image against the custom sandbox image requirements.